Elena manages a fleet of Macs and Windows laptops. She switched off every telemetry option for the company's Claude app and wrote in her notes that the device identifier no longer leaves the machines. A colleague asks whether that note is complete.

It is not. Claude Desktop on third-party (3P) stores a random device identifier in the `ant-did` file, and several kinds of traffic carry it:

- While essential or non-essential telemetry is on, the app sends the identifier to Anthropic with an organization ID.
- On macOS and Windows, update checks also send it until auto-updates are turned off.
- With the Enterprise Admin Console, usage analytics reports carry it too.

On Elena's devices, update checks keep sending the identifier as long as auto-updates remain on. If her company uses the Enterprise Admin Console, her note should list the usage analytics reports as well.